# How `/explore-data` Judges Data Quality

The `/explore-data` skill belongs to the data analyst plugin in Anthropic's knowledge-work-plugins repository on GitHub. It tells Claude how to profile a table or uploaded file before analysis begins. Its Quality Assessment Framework has four areas: a completeness score, consistency checks, accuracy indicators and a timeliness assessment. Accuracy indicators are red flags such as placeholder or impossible values. The other three areas are described below.

**Completeness** is rated column by column, from the share of values that are not null. Above 99% non-null, a column is Complete and rated Green. At 95-99% it is Mostly complete and Yellow, and the nulls should be investigated. At 80-95% it is Incomplete and Orange, and the task is to understand why and whether it matters. Below 80% it is Sparse and Red, and it may not be usable without imputation, meaning filling in the missing values.

**Consistency** covers five kinds of problem. One concept may be represented in several ways, as with "USA", "US", "United States" and "us". Types may be inconsistent, with numbers stored as strings or dates in various formats. Referential integrity fails when a foreign key matches no parent record. Business rule violations include negative quantities, end dates before start dates and percentages > 100. A cross-column conflict appears when status = "completed" but `completed_at` is null.

**Timeliness** comes down to four questions. When was the table last updated? What update frequency is expected? Does load time lag behind event time? Does the time series have gaps?